**Writing the prompt for a repository session: a before and after**

A developer uses self-hosted Claude Managed Agents for a job that suits a Git repository: getting an agent's changes onto a branch that teammates can review. (Code review and answering questions about code are the other good fits. Files that live outside any repository should be moved in and out of the session instead.) The server allows pushes under `refs/heads/agent/`. Her first prompt reads:

```text
Rename the logging helper, push it, tag the result v2, and delete the old branch.
```

Three things are wrong with it.

**No branch is named.** The agent isn't told which branches are allowed until the server has refused a push. Stating the target in the prompt avoids that refusal.

**Nothing mentions new commits.** The repository was cloned into the session's sandbox, and the server never refreshes that clone. A colleague has merged work since the session began, so the agent has to be told to fetch it.

**Two requests are impossible.** Agents on a self-hosted server can't push tags or delete branches. SSH and Git LFS are unavailable too.

The revised prompt:

```text
Fetch the newest commits first. Then rename the logging helper
and push the change to agent/rename-logger.
```

She plans to create the tag and remove the old branch herself.

One step remains once the session finishes. The server logs a `git push ref` line, and its `outcome` field can read `ok` even when the Git host rejected the push. She therefore opens `agent/rename-logger` on the host and confirms that the commit is present before counting the work as saved.